**Is there a quick way to confirm that two laptops ended up with the same Claude Code managed policy?**

Compare `managed_settings.resolved_sha256` on the `claude_code.managed_settings_resolved` event (Claude Code v2.1.274 or later). Turn it on first:

```bash
export OTEL_LOG_MANAGED_SETTINGS=1
```

A value in project or local settings won't enable it. The digest is a SHA-256 of the resolved managed settings, taken before redaction, over JSON with recursively sorted keys and no whitespace. Matching digests mean the machines resolved the same managed settings.

It's opt-in because someone could recover a short policy by hashing guesses. Expect no digest on `refused` events or when no managed settings resolved.